Someone writing a small convenience function inside the Anthropic Python SDK assumes that leaving it out of the documentation keeps it internal. That assumption is wrong in the anthropic-sdk-python repository. Its CLAUDE.md says anything importable without an underscore is public, documented or not.

For that reason new modules, attributes and parameters start private and are made public on purpose. The test is whether users need the name, because every public name has to be supported from then on. A helper, constant or parameter stays private when only the SDK uses it, even if exposing it would be convenient.

His function is called only from other SDK code, so it should not be importable without an underscore. Existing modules such as `_compat.py`, `_models.py` and `_utils` carry that underscore in their names.